**Requests from a design review: which ones are allowed?**

A reviewer asks for four edits to a login control: make it bigger, switch it to dark, shrink only the logo, and use the company typeface. The first two are permitted. The last two aren't, because the logo's proportion to the words and the font must stay as specified, and so must the colors. These limits apply to the Claude button, the logo-then-words control for Claude Platform OAuth. That service is a prerelease beta that can change and might not suit production use.